# Registering an identity provider with `anthropic_federation_issuer`

The Anthropic Terraform provider, a public beta installed from the address `anthropics/anthropic`, includes a resource named `anthropic_federation_issuer`. It records an external OpenID Connect (OIDC) identity provider that an organization trusts for the RFC 7523 jwt-bearer grant. In that grant, a JSON Web Token (JWT) from the provider is presented as an assertion and exchanged for a token.

Two string arguments are required. The first, `issuer_url`, is the value compared with the JWT's `iss` claim, and the match must be exact. The second, `name`, is a slug made of lowercase letters, digits and hyphens. No two issuers in one organization can share a name, and a duplicate returns 409.

The example in the resource's documentation registers GitHub Actions with only those two arguments:

```terraform
resource "anthropic_federation_issuer" "example_federation_issuer" {
  issuer_url = "https://token.actions.githubusercontent.com"
  name       = "github-actions"
}
```

Nothing in this configuration says where the issuer's signing keys come from. That choice belongs to the optional `jwks` attribute, named for the JSON Web Key Set (JWKS), and its default is OIDC discovery. An issuer created from the block above therefore obtains its keys through discovery. The attribute has three nested options: `discovery`, `explicit_url`, whose `url` names the JWKS endpoint, and `inline`, whose `keys` is a string of inline JWK objects.